**Q: At startup our service calls the Models API to list what's available, and a nightly job goes through Message Batches. Will both keep working once we point the SDK at Bedrock's mantle URL?**

Neither will. Amazon Bedrock's `bedrock-mantle` endpoint serves Claude through the Messages API at `/anthropic/v1/messages`, and five other API endpoints are not available on it:

- Message Batches
- Models
- Admin
- Compliance
- Usage and Cost

The startup call and the nightly batch submission both need to change. For model selection, use the published Claude in Amazon Bedrock model IDs directly. They carry an `anthropic.` prefix, for example `anthropic.claude-sonnet-5` for Claude Sonnet 5. Any tooling you built on the Admin or Usage and Cost endpoints is affected in the same way.